**Q: A colleague told me MCP servers can never log to stdout, full stop. Mine is served over HTTP. Do I have to rip out my stdout logging?**

You don't. The rule your colleague remembers is real, but it covers only STDIO-based Model Context Protocol (MCP) servers. In those, anything written to standard output (stdout) corrupts the JSON-RPC messages and breaks the server, so stdout must not be used for logs.

An HTTP-based MCP server is different: logging to standard output is fine, because it doesn't interfere with HTTP responses. Your existing logging can stay as long as the server is HTTP-based. If you later run it as a STDIO server, those stdout writes have to go. In Python that includes `print()`, which writes to stdout by default.